A grant-finding agent for small nonprofits works under a spending allowance and reports what is left on each call. The day summarization of old history ships, calls start failing with 400 errors, first on the summary request and then on ordinary turns after it.

Two Claude Platform features are colliding. The allowance is a task budget, with the leftover amount sent as `output_config.task_budget.remaining`. The summarization is on-demand compaction (beta on select models, header `compact-2026-09-04`). The API rejects `remaining` on a request that sets the `compaction` parameter, and also on every request that carries the resulting `compaction` block.

Omit `remaining` from both kinds of request. Agents built on the SDK tool runner need the same care: the runner forwards the task budget unchanged on its compaction request, so `remaining` must stay unset in the runner's parameters.